Drivers ask a parking-garage assistant on `claude-opus-5-6` how many spaces are left. The availability tool returns a number, the API call succeeds, and now and then the phone screen shows nothing. The developer's code assumed that a normal finish always carries text.

It doesn't always. The Claude Messages API sometimes returns an empty response, exactly 2–3 tokens with no content, with `stop_reason: "end_turn"`, the value for natural completion. This typically occurs when Claude determines that the assistant turn is already complete, particularly after tool results. Python code can catch it by testing both conditions:

```python
if response.stop_reason == "end_turn" and not response.content:
    print("Empty response")
```

Two common causes are worth checking next: text blocks added immediately after tool results, and sending Claude's completed response back with nothing added.